`roles/claude.admin`, shown as Claude Admin, is the broadest of the three predefined IAM roles in Claude Models on Google Cloud (Anthropic managed). It allows everything `roles/claude.user` allows, such as creating and changing workspace resources, plus the permissions checked on your Anthropic organization. Those checks concern organization-level routes, which act on the Anthropic organization as a whole and not on one workspace.